An engineering manager at a logistics firm missed a hands-on Anthropic training session. She wants to know whether the exercises are public, under what terms her team can use them, and whether she can send back a fix for a typo she noticed.

The exercises are in the GitHub repository anthropics/cwc-workshops, which holds materials from Anthropic-run Code with Claude workshops. Each workshop has its own folder, such as `rightmodel/`, `agent-battle/` or `building-blocks/`. The repository is licensed under the Apache License 2.0, and the terms are in its `LICENSE` file.

Her typo fix has nowhere to go. The repository's README states: "Not maintained and not accepting contributions." If her team finds something broken or out of date, it should plan to correct its own copy.